**Q: My Claude Managed Agents task breaks into a lot of small pieces whose findings need merging at the end. Is there something built in for that shape of job?**

Dynamic workflows fit it. Claude Managed Agents added them in beta on October 9, 2026, under the `managed-agents-2026-04-01` beta header, for work with many pieces, such as reviewing hundreds of documents. A workflow is a program that runs many agents in phases and combines their results, which covers your merge step. The agent writes that program itself. The server then executes it in the background as a workflow run, and `workflow_run.*` events on the session's event stream let you follow along.